**How Cooke's product managers use Claude**

Cooke's product managers use Claude for three tasks, according to Anthropic's August 20, 2026 article on monday.com. They have it turn approved charters and requirements into initial project plans, generate status reports, and surface risks and issues. Those risks and issues feed straight into the seafood company's RAID logs, the records in monday.com that receive them. The work covers roughly 200 active and proposed projects.